**Resolving `search_result_index` in Python**

`search_result_index` gives the 0-based position of the cited block among all `search_result` blocks in a Claude Messages API request, counted in order of appearance through every message and tool result. The second result in the request is cited as `search_result_index: 1`. The function below gathers the blocks from messages stored as dictionaries.

```python
def collect_search_results(messages):
    found = []
    for message in messages:
        if isinstance(message["content"], str):
            continue
        for block in message["content"]:
            if block["type"] == "search_result":
                found.append(block)
            elif block["type"] == "tool_result" and isinstance(block["content"], list):
                found.extend(b for b in block["content"] if b["type"] == "search_result")
    return found

cited = collect_search_results(messages)[citation["search_result_index"]]
```